**Shaping a rough idea into a formal proposal**

Gabriel has a company design memo describing a new Model Context Protocol (MCP) feature, and a working group has agreed to sponsor it. He needs to know which headings reviewers expect.

The memo has to become a Specification Enhancement Proposal (SEP), and the template `seps/TEMPLATE.md` in the modelcontextprotocol/modelcontextprotocol repository gives the structure. A SEP opens with a preamble, followed by these sections in order:

1. Abstract
2. Motivation
3. Specification
4. Rationale
5. Backward Compatibility
6. Security Implications
7. Reference Implementation

The Abstract runs to about 200 words, so Gabriel's two-page summary needs trimming. He can start from the template and move the memo's content under the matching headings.